Every January, an executive assistant named Hannah opens the past year's board presentations one at a time, finds the revenue slide in each, and retypes the numbers into a clean table before anyone can analyze them. She assumes an AI tool would need that same clean table first.

Claude Cowork doesn't need it. It extracts figures such as quarterly revenue directly from a folder of PowerPoint board decks, with no preparation of the files. Hannah starts a task from the Claude Desktop app, which lets Claude read local files while the app is open, points Claude at the folder, and asks it to pull the revenue figures from the Q1 through Q4 2025 decks. Claude extracts the number from each deck. Before the figures reach the board, she opens one original deck and confirms that the extracted revenue matches the slide.